Connect token replacement, for an MCP tunnel in Claude Enterprise, is an ordered procedure. The connect token is the credential that the tunnel client reads at startup. First, every install of the tunnel is switched to the new token. Only then does an Owner revoke the old token. A leaked token is the exception. In that case you follow the procedure for responding to a leaked credential instead, and this holds on a research preview tunnel too.